# Pull request description: make the model router safe for Claude Fable 5.1

**Context.** Our router sends hard turns to `claude-fable-5-1` and hands easy ones to an earlier model within the same Claude API conversation. The September 1, 2026 release changed several behaviors that the router depends on.

**1. Forced tool calls removed.** The old request builder sent this fragment:

```json
{"tool_choice": {"type": "any"}}
```

Claude Fable 5.1 and Claude Mythos 5.1 launched without support for the `any` and `tool` types, and both return a 400 error. The builder now sends `auto`, which, like `none`, was unchanged. Strict tool use is enabled so that tool inputs are guaranteed to match the schema. Structured outputs give that guarantee too.

**2. Downgrades lose reasoning.** A thinking block (the reasoning a model returns, which we replay on later turns) from either model is preserved only for that model or a newer one. When the router steps down to an earlier model, the API drops the replayed block. The router now logs each downgrade.

**3. History is frozen.** Claude Fable 5.1 requests are also checked for changes ahead of a replayed block. An edit to `system`, `tools`, or an earlier message yields a 400 error for accounts new on or after August 31, 2026. On Amazon Bedrock and Claude Models on Google Cloud (Google managed), "new" goes by first use of any Claude model there. I deleted the helper that rewrote `system` on every turn.

**4. Visibility.** Requests now carry the `thinking-binding-controls-2026-08-01` beta header. It reports dropped blocks in the `input_transformations` response field, which we log. It also allows `prefix_mismatch_behavior`, which chooses between rejecting and dropping blocks that fail the check.

**Question for reviewers:** reject or drop in production?